A music-licensing platform's first draft of a notification handler is short: when a notice about a record label arrives, mark that label as changed and alert the account manager. Some alerts turn out to describe nothing new.

The notice is the Claude Platform organization webhook event `user_profile.program_status_updated`, labeled **Program status updated** in the Claude Console. It says only that a customer's Enterprise Frontier Safeguards (EFS) status might have changed. The handler should read `data.user_profile_id`, retrieve that user profile, and act on its `programs.efs` (C#, Go: `Programs.Efs`), for example by moving traffic off EFS when the status is `rejected`. What the profile shows can be more recent than the event that prompted the lookup. If the retrieval returns a 404 error, the user profile was deleted. Events don't report every change, so scheduled checks continue.